**Grepped my whole deployment directory for `tunnel.id`, which the failed setup log names. No hits. Docker Compose, Claude Enterprise MCP tunnel. Did I download the wrong files?**

An empty search doesn't point to wrong files. The setup component's log uses the Helm chart's names even on Docker Compose, so you translate them:

| Name in the log | Docker Compose location |
| --- | --- |
| `tunnel.id` | `TUNNEL_ID` in `.env` |
| `tunnel.domain` | `TUNNEL_DOMAIN` in `.env` |
| A key of the `mcp-tunnel` Secret | A file in `data/` |

For your message, open `.env` and check `TUNNEL_ID`. If a later error names a key of the Secret, look for the corresponding file in `data/`. Once you've corrected the cause, run setup again unless that error calls for another step.